**`char_location` citations**

`char_location` is the `type` of a Claude API citation that points into a plain-text document. It has five other fields: `cited_text` is the quote, `document_index` says which document it came from, `document_title` gives that document's title, and `start_char_index` and `end_char_index` mark the quote's position in characters. A Python example:

```python
{
    "type": "char_location",
    "cited_text": "Opened blenders can be returned within 15 days. ",
    "document_index": 0,
    "document_title": "Returns policy",
    "start_char_index": 47,
    "end_char_index": 95,
}
```